**`tool_result` blocks in programmatic tool calling**

A `tool_result` block carries a tool's result back to Claude. Under programmatic tool calling on the Claude API, configured in the Anthropic Go SDK through `ToolParam.AllowedCallers`, it is the only block type permitted in the user message that answers a pending call. The pending call appears as a `ToolUseBlock`, and the user message in the next request must hold `tool_result` blocks and nothing else.